Local and remote session transcripts in the Claude Enterprise Compliance API treat non-text file content differently. A local transcript, from a session on a user's machine, puts a placeholder there. A remote transcript, from a session in the cloud, omits it. In both, file contents enter only by way of tool calls in the transcript and only as text. OpenTelemetry logging for Cowork and Claude Code records file paths, and Claude Code has an optional, size-capped setting for capturing contents too.